The `id` of each plugin in a Plugins API listing is the `plugin_` value that you add to a Claude Tag Bundle, which loads plugins for Claude in Slack. Filter the listing with `owner_type=organization` to get the plugins that your organization published. This route depends on the publisher, and it doesn't cover plugins from Anthropic, since the Plugins API doesn't list those. The Claude Tag API that takes the ID is in beta and available to Claude Enterprise organizations only.